Months ago, Wei, a backend developer at a publishing firm, set `DO_NOT_TRACK` on his laptop and forgot about it. Now his firm has started requiring verified devices for reaching Claude Code sessions from a distance, and he asks whether his setup needs any attention.

It does. According to Anthropic's June 25, 2026 announcement of Trusted Devices, a beta feature for Team and Enterprise plans, a member who has `DISABLE_TELEMETRY` or `DO_NOT_TRACK` set needs to unset it to use Remote Control once the organization requires trusted devices. Remote Control is how members view or steer local Claude Code sessions remotely. The condition applies to Wei because an Owner at his firm turned on Require trusted devices. He therefore unsets `DO_NOT_TRACK`, and does the same for `DISABLE_TELEMETRY` if that is set as well. He also has to verify his device before he can view or steer a session remotely.